A wedding-seating planner has each venue pay for its own Claude usage. One Monday, calls for a single venue come back as `403`, and the developer searches the response body for an explanation that isn't there.

The planner uses linked billing, part of Claude Platform OAuth (beta) on the Claude API. A connection ties a customer's Claude organization to one of the app's user profiles. The code `user_profile_billing_not_authorized` means that no connection lets this request bill the profile it names, and the response never says why.

The developer has to check four causes, in this order:

1. The request itself is wrong.
2. The venue never linked through this app.
3. The connection has ended.
4. The status reads `connected`, yet the request is refused.

Checking whether the venue is linked through the expected app separates causes 2, 3 and 4.